A contractor at an audiovisual integration firm has been asked to automate a client's Cisco and Polycom rooms through Zoom, and she wants one trustworthy list of every call available before she quotes the job. The Zoom plugin for Claude, kept in the `partner-built/zoom-plugin` folder of Anthropic's knowledge-work-plugins GitHub repository, includes such a list at `skills/rest-api/references/crc.md`. CRC stands for Conference Room Connector. The file describes itself as the "authoritative endpoint inventory for Conference Room Connector" and says it mirrors the official Zoom API Hub OpenAPI document for that product area. Each entry gives an HTTP method, a path, a short summary and an operation ID, grouped by tag, so she can scan the tables and see what the API covers.